**Blocking one connector's skills while keeping its tools**

An organization may want members to keep calling a connector's tools in Claude Code but load none of the skills it delivers through the Model Context Protocol (MCP), not even by typing a skill's command. This restriction applies to a single connector at a time. Go to **Organization settings > Connectors**, open the connector in question, and switch off **Skills from this connector**.